**Incident review: long turns lost at the half-hour mark**

*Platform: Claude Models on Google Cloud (Anthropic managed). Feature: Resumable Messages, beta, header `resumption-2026-10-08`.*

**What happened.** A code-analysis worker enabled Resumable Messages, the feature that lets a stopped turn continue by sending back a resumption token. Short jobs finished normally. Several long jobs ended after about 30 minutes, and the worker had no token to resume them with.

**Cause.** The worker never set a server timeout, which is how long the API works on one request. The default is 60 minutes. On the Anthropic-managed Google Cloud offering, a request can end after 30 minutes, and a request that ends this way has no resumption token. The default timeout was therefore never reached.

**First fix, rejected.** An engineer proposed `server_timeout_minutes: 45`. The value is valid, because the top-level field takes any integer from 15 to 60 when the beta header is sent. It still falls after the 30-minute point. On this platform the value should be between 15 and 29.

**Fix applied.** Every request now carries this top-level field:

```json
{
  "server_timeout_minutes": 25
}
```

A request that reaches this timeout ends in a 200 response with `stop_reason: "server_timeout"`, sometimes earlier than the set value. When the response has a token, the worker resumes it as it resumes a `max_tokens` stop. It still checks `stop_details` for a `resumption` field of type `unavailable`, since other conditions can prevent a token.

**Other deployment.** The team also runs on Claude Models on Google Cloud (Google managed), where Resumable Messages is in beta too. The 30-minute rule is specific to the Anthropic-managed offering. The Google-managed rules deal with prompt caching, token scope, batch prediction jobs, and message threads, and they were reviewed separately.